A woodworking instructor teaches online with one camera on his face and another pointed at the bench. He also wants students to test their equipment before class. His developer looks for Windows examples that cover both needs.

The samples guide in the Zoom plugin for Claude lists several Zoom Video SDK Windows samples about cameras and sharing. Two use an extra camera: VSDK_Share2ndCameraAsMultiCam shows a secondary camera as multi-camera sharing, and VSDK_Share2ndCameraAsShareScreenDemo sends camera content as the share. VSDK_MultiStreamVideo demonstrates multiple video streams with multi-camera support.

For the equipment check, VSDK_PreviewCameraAndMicrophone gives a device preview for pre-join device testing. If the developer needs to process shared content in a custom way, VSDK_ShareScreenPreprocessorDemo covers share preprocessing. All five are in Zoom's official repository, https://github.com/zoom/videosdk-windows-rawdata-sample.